**Q: Finance is asking for the Anthropic price of EFS, and also why I flagged data transfer as a risk when the bucket is ours.**

There's no Anthropic price to give them: Anthropic doesn't charge for Enterprise Frontier Safeguards (EFS, in beta). On Claude Platform on AWS, the costs show up on your cloud provider's bill, which covers storage, reads, writes, and key operations, plus any network transfer that applies. Your transfer flag is reasonable. Anthropic reads and writes your bucket from its own regions, and that can affect your network transfer costs. Anthropic recommends setting the workspace's **AWS region** to `us-east-2` to avoid network transfer costs; this is optional, but the region can't be changed later.